**Tools of Claude's bioRxiv connector**

The bioRxiv connector gives Claude nine primary tool calls for working with bioRxiv and medRxiv preprints:

- `search_preprints`
- `get_preprint`
- `get_categories`
- `search_published_articles`
- `search_biorxiv_publications`
- `search_publisher_articles`
- `search_by_funder`
- `get_content_statistics`
- `get_usage_statistics`

On the provider side, the connector queries the official bioRxiv/medRxiv RESTful API. The metadata that this API serves is stored in their PostgreSQL database.